**If I switch my Claude Agent SDK app to a custom system prompt, do I lose the project notes in my CLAUDE.md?**

No, they keep working. CLAUDE.md files hold persistent project context and instructions for Claude, and the Claude Agent SDK does not put them in the system prompt. It injects their content into the conversation and leaves the system prompt untouched. As a result they work with any configuration: the minimal default, the `claude_code` preset (with or without `append`), or a custom string.

What decides whether the file loads is the matching setting source. Default `query()` options load CLAUDE.md automatically, but if you set `settingSources` (TypeScript) or `setting_sources` (Python) yourself, include the sources you need.